After pointing Office agents at the company's own OpenTelemetry collector, a monitoring specialist sees traces arriving but an empty metrics view. He is about to open a support ticket about missing counters.

This is expected behavior. Metrics aren't sent to custom collectors, and the `office_agent.*` counter namespace routes to Anthropic only. The same signals still reach him in another form: every internal product counter also records a span event with the same name on the currently active span. A span event is a timestamped marker attached to a span, so his trace data holds the equivalent of the metrics stream.

To rebuild a counter, he counts span events by name, for example `office_agent.doc_edit_applied_total` for Word edits. Custom collectors are available to Claude Enterprise organizations and to Amazon Bedrock, Google Vertex AI or gateway deployments.